Two analysts at the same company use Claude Desktop on 3P (third-party deployments) through one LLM gateway. The platform engineer notices that one laptop loads tool definitions only when needed, while the other puts all of them into every request. Nobody changed any configuration.

The app version explains it. The behavior is MCP tool search, which loads MCP tool schemas on demand, and its default on most gateway deployments depends on the release:

- **Claude Desktop 18.57950.1 or later**: tool search is on unless `toolSearchEnabled` is set to `false`.
- **Earlier versions**: tool search stays off unless `toolSearchEnabled` is set to `true`.

For the same behavior on both laptops, the engineer can update the older one or set the key explicitly. Some deployments differ: a Claude apps gateway whose policy has `code` settings, for example, has tool search off by default.